**Q: Our reviewers want to know exactly what prints at the bottom of a tear sheet from the S&P Global plugin. What does the footer say and how is it styled?**

The tear-sheet skill (anthropics/financial-services) builds it with `createFooter(date)`, which returns a docx `Footer` object holding two lines. The first reads "Data: S&P Capital IQ via Kensho | Analysis: AI-generated | [date]", where the date is the string passed in, such as "February 23, 2026". The second reads "For informational purposes only. Not investment advice." Both lines are centered and italic, at size 14 (7pt), in the color 666666. The first line comes from this template:

```javascript
text: `Data: S&P Capital IQ via Kensho | Analysis: AI-generated | ${date}`,
```